**Claude, Claude Code and Claude Cowork compared: Launch stage roles**

The Launch stage chapter of Anthropic's Founder's Playbook, which covers the phase after a startup's MVP, says all three forms of Claude are in full use at this point and that each produces outputs the other two take as inputs. Their assignments differ.

**Claude Code examines the codebase.** In security work it goes first, scanning the code against the compliance frameworks (such as SOC 2, GDPR and HIPAA) and standards required by the target market. The playbook says this reveals compliance gaps as well as vulnerabilities.

**Claude prioritizes and designs.** Given the scan findings, it helps rank the remediation work and design the access management, audit logging and controls that enterprise buyers will request before signing. It also designs the lightweight, repeatable product management processes meant to run without founder intervention: the structure of the product timeline and work cycles, the required contents of a spec before Claude Code touches a feature, the triage and routing of bug reports, and the coverage and distribution of the weekly metrics report.

**Claude Cowork builds and runs operations.** After process design is done, it schedules sprint ceremonies, routes incoming bug reports to the right place, compiles weekly metrics from connected data sources, and maintains the feedback loop that carries user signals into product decisions.

Design is not exclusive to Claude. Once an audit of the founder's operational load is complete, the playbook assigns Claude Cowork the workflow logic for automation candidates: each workflow's trigger, its decision rules, the form of its output, and that output's destination.